**AWS Marketplace in Jamf's Claude Enterprise purchase**

AWS Marketplace was the channel through which Jamf, the Apple device management and security company, procured Claude Enterprise. Anthropic's case study gives two reasons for the choice: accelerated procurement cycles and consolidated billing. The intended effect was that Jamf's teams could access Claude Enterprise capabilities sooner.